`diagnostics` in a Claude API Messages response went from sometimes omitted to always present in two steps. On September 18, 2026, it became a constant field for requests that sent the `cache-diagnosis-2026-04-07` beta header. On September 23, 2026, every `POST /v1/messages` response began to include it. The field belongs to cache diagnostics, and a request that lacked the `diagnostics` object gets this value:

```
"diagnostics": null
```